**Why Claude Code plugin evals need git 2.31 or later**

A repository's git configuration can launch hooks, credential helpers and similar programs, and Claude Code turns these off for every plugin eval run through `GIT_CONFIG_COUNT` environment configuration. Git reads that configuration only from version 2.31. With an earlier `git` on `PATH`, the programs could still execute, so Claude Code v2.1.283 and later run no case at all and exit 1. Upgrade to git 2.31 or newer and rerun the suite; without any git installed, evals run normally. The failure message contains "is too old for claude plugin eval".

```bash
git --version
```